Tomás has several `key.pem` files scattered across old project folders and cannot remember which one belongs to his domain. His login to publish a recipe MCP server is rejected because the signature does not match.

The official MCP Registry (in preview) helps narrow this down. When a signature does not match during `mcp-publisher login dns` or `mcp-publisher login http`, the Registry's error includes fingerprints of the published keys it tried. The published keys are the public keys found in his DNS TXT record or his `/.well-known/mcp-registry-auth` file.

Tomás can compare those fingerprints with the key he intended to publish. The comparison helps identify two problems: a stale record that is still published, or a mismatch between the private key he is logging in with and the public key that is published.